*I've got three candidate code-review prompts for Claude Sonnet 5 and a big eval suite. Must every tweak run against the full suite, and which number should I watch?*

A subset is the recommended way to iterate. Take a portion of your evals or test cases, run the prompt variants against it, and use the results to validate gains in recall or F1 score. Recall measures how many of the real bugs were reported; F1 combines recall with precision, the share of reports that are correct. These metrics are relevant because a harness tuned for an earlier model might show lower measured recall on Claude Sonnet 5 while precision typically rises. Measuring shows whether a change, such as asking for coverage instead of filtering, really delivered.